Private address ranges need no action from you: the `cma-sandboxes` Helm chart blocks Claude Managed Agents (beta) sandboxes from them already. Addresses of yours outside those ranges are different. Write each one as a CIDR, for instance `203.0.113.10/32` for the Kubernetes API endpoint, and put it under `egress.clusterCIDRs`. In some cases `egress.clusterIsPrivate: true` stands in for that list, and the chart's install guide says when. To state that the Claude API is at a public address, set `egress.cmaServer.public` to `true`.